Claude for Outlook, the add-in that brings Claude into the Outlook inbox and calendar, drafts replies, reply-alls, and forwards. Each draft lands unsent in Outlook's compose pane. The drafts can be written in the user's own voice, on one condition: the user lets Claude learn that voice. The add-in is generally available on the Pro, Max, Team, and Enterprise plans.